**`{target}` as a group ID**

`{target}` in the Plugins API installation settings path says whom a setting applies to, and it accepts a group's `rbac_group_` ID. `GET /v1/organizations/rbac_groups` supplies that ID and needs the `read:rbac_groups` scope. A `POST` gives the group a setting of its own. A `DELETE` removes it, after which the group follows the organization again. Both changes need `write:plugins`. The API is limited to Claude Enterprise organizations.

```
POST   /v1/organizations/plugins/{plugin_id}/installation_settings/{target}
DELETE /v1/organizations/plugins/{plugin_id}/installation_settings/{target}
```